**Q: What do people mean by latency for an LLM, and is it purely a network thing?**

Latency is the time a large language model takes to respond: the delay between submitting your prompt and receiving the generated output. Lower latency means faster responses, which is crucial for real-time applications, chatbots, and interactive experiences.

Network conditions can affect it, but they are only one factor. Model size and hardware capabilities can matter as well, and so can the complexity of both the prompt and the response being generated. The concept is not unique to Claude, so when responses from any language model feel slow, the network is only one of several possible causes to consider.